**Once Claude Desktop on third-party (3P) has its Anthropic connections disabled, will my network logs show only our inference provider?**

Expect a few other entries. Turning off the connections to Anthropic leaves some connections to other hosts in place. The virtual machine that the app uses for tasks checks for its own updates directly. The app also reaches certain hosts for Code sessions, the sessions that run Claude Code. The Locked down profile, Anthropic's complete configuration for turning these connections off, names those hosts.

Windows devices have two more topics to review: Windows Error Reporting and certificate checks. Separately, a device installed with the standard installer still reaches Anthropic's `downloads.claude.ai` at session start for the VM workspace bundle and Claude CLI binary.